**My Security posture poller dies halfway through a run. Do I need checkpoint-and-resume logic?**

No. If a request to the Compliance API Activity Feed still fails after your retries, end the run. In the scheduled design, every run re-reads a fixed 4-hour look-back window and drops activities whose `id` is already stored. The next run therefore reads its whole window again and picks up what the failed one didn't reach.

A longer outage has its own safety net. If runs fail or stop for more than 4 hours, some activities fall outside the short window. The next daily re-read, which is the same loop run once a day with a 15-day look-back, reads the activities those runs missed.